# Protocol eras and mcpdo: tasks and events

`mcpdo` is the experimental connection client in the `@modelcontextprotocol/inspector` package. It connects to an MCP server once and runs many commands against that named connection. Every connection speaks either the legacy or the modern protocol era, and two features depend on which one was negotiated.

**Tasks need a flag only on legacy connections.** When a tool requires task support, a plain `tools/call` on a legacy connection refuses it. Adding `--task` turns the request into a task-augmented call:

```bash
mcpdo @my-server tools/call --task start_job size:=large
```

On a modern connection the flag is irrelevant: the server chooses, request by request, whether to answer with a task, and `--task` alters nothing on the wire. The flag also does not make the call asynchronous. The command blocks until the task finishes and then prints the final result. A task that reaches the `input_required` state is asking a question, and `mcpdo` treats that question like any other elicitation (a prompt the server raises mid-call).

**Events exist only on modern connections.** The Events extension, `io.modelcontextprotocol/events`, is defined for the 2026-07-28 protocol and later. To use it, connect with `--era modern` or use a catalog entry that sets `protocolEra: "modern"`:

```bash
mcpdo connect my-server --era modern
mcpdo @my-server events/list
```

If the connection is legacy, or the server does not advertise the extension, each `events/*` command fails with `events_unsupported` and sends nothing. On a supported connection, `events/list` walks every page of the server's event types. A type with an invalid `x-mcp-header` annotation is left out of the list and reported under `excluded`.